**Keeping current subscriptions while adding one**

Suppose an endpoint gets `external_storage.failed`, and you want `external_storage.recovered` as well. Send both names in the update, the old one included:

```json
{"enabled_events": ["external_storage.failed", "external_storage.recovered"]}
```

Sending just the new name would remove the first subscription. In organization webhooks (Claude API, beta), a non-empty `enabled_events` array in an update request replaces the whole list of event types rather than extending it.